**Pre-release checklist for a user-defined tool in the Claude Messages API**

Run through these four checks before shipping a tool definition in the request's `tools` parameter.

**1. Does the description answer the basic questions?** It should say what the tool does, when to use it, what data comes back, and what every parameter means. "Gets the stock price for a ticker." fails this check, especially when the `ticker` property has only a `type` and no `description`. Wording that short leaves Claude with many open questions about the tool's behavior and usage.

**2. If the tool has examples, are they shaped correctly?** The `input_examples` field is an array of input objects, added at the same level as `name`, `description` and `input_schema`. Each object has to satisfy the schema. For a `get_weather` tool whose `location` is required and whose `unit` is optional, this array qualifies:

```json
"input_examples": [
  {"location": "San Francisco, CA", "unit": "fahrenheit"},
  {"location": "Tokyo, Japan", "unit": "celsius"},
  {"location": "New York, NY"}
]
```

The New York entry leaves out `unit`, which is allowed because only `location` is required. An entry without `location` would be invalid.

**3. Is the token cost accounted for?** Expect around 100 additional input tokens per example made of a few flat values, and around 200 per example with nested objects. The three flat weather examples add something like 300.

**4. Does this kind of tool accept examples at all?** User-defined tools do. Among Anthropic-schema client tools (the ones declared by a date-versioned `type`), only some do, so confirm support before copying the field onto one of them.